# Code review: porting a Claude call from Python to PHP and Ruby

A teammate is porting a Messages API call to Claude Opus 5.6. The original uses the Anthropic Python SDK, installed with `pip install anthropic`:

```python
import anthropic

client = anthropic.Anthropic()
message = client.messages.create(
    model="claude-opus-5-6",
    max_tokens=1024,
    messages=[{"role": "user", "content": "Hello, Claude"}],
)
print(message.content)
```

**Comment 1, PHP parameter name.** The draft carried over Python's underscore spelling, `max_tokens`. The Anthropic PHP SDK takes the camelCase named argument `maxTokens`. The corrected file also imports `Anthropic\Client` and `Anthropic\Messages\Model`, and reads the reply from `$message->content`:

```php
<?php

require 'vendor/autoload.php';

use Anthropic\Client;
use Anthropic\Messages\Model;

$client = new Client();
$message = $client->messages->create(
    model: Model::CLAUDE_OPUS_5_6,
    maxTokens: 1024,
    messages: [['role' => 'user', 'content' => 'Hello, Claude']],
);
print_r($message->content);
```

**Comment 2, PHP setup notes.** The README lists only the SDK package. Please give the full install command, which adds Guzzle too: `composer require "anthropic-ai/sdk" "guzzlehttp/guzzle:^7"`.

**Comment 3, Ruby parameter name.** Don't apply the PHP rename here. The Anthropic Ruby SDK keeps `max_tokens`, as Python does, so this version is approved:

```ruby
require "anthropic"

client = Anthropic::Client.new
message = client.messages.create(
  model: Anthropic::Model::CLAUDE_OPUS_5_6,
  max_tokens: 1024,
  messages: [{ role: "user", content: "Hello, Claude" }]
)
puts(message.content)
```

**Comment 4, Ruby setup notes.** Add `bundle add anthropic` to the README. Mention as well that the Ruby model constant is `Anthropic::Model::CLAUDE_OPUS_5_6`, whereas PHP writes `Model::CLAUDE_OPUS_5_6` after its import.